**Tomas Oliva on OpenRouter's use of Claude Platform on AWS**

Tomas Oliva, an AI Platform Engineer, described OpenRouter's experience with Claude Platform on AWS in a quote published by Anthropic. He said it gave OpenRouter and its users direct access to the latest features of the native Claude API. Access, he said, was controlled "through the same AWS IAM credentials we use for other AWS services." Oliva added that it had delivered consistent performance on uptime, latency, and throughput.